Rosa builds a scheduling assistant for a chain of bakeries. Her agent keeps notes in a memory store, a container that holds individual memories, and one note still lists the opening hours of a branch that closed last month. She wants that single note gone while the other notes stay where they are.

The Delete a Memory endpoint of the Claude API on Amazon Bedrock, a beta endpoint, removes exactly one memory from one memory store. The request uses the HTTP method `DELETE` and names both the store and the memory in its path:

```
DELETE /anthropic/v1/memory_stores/{memory_store_id}/memories/{memory_id}
```

Rosa puts the store's ID in place of `{memory_store_id}` and the outdated note's ID in place of `{memory_id}`. The deletion does not remove the memory's versions, which List Memory Versions still returns while they are retained.